A supplier quality specialist at a site with no searchable record of past defects is reviewing a finding against a casting vendor. Nothing earlier turned up, and a colleague suggests writing it up as the first time this has happened.

The claude-for-manufacturing plugin's supplier-caused flag contract rules that reading out. Its `recurrence` field has four values: `first_occurrence`, `recurrence_prior_capa_held`, `recurrence_prior_capa_failed` and `no_searchable_history`. The last one fits this site:

```yaml
recurrence: no_searchable_history
```

On receiving that value, the `supplier-quote-request` skill degrades, meaning it continues with a stated limitation. It says that history could not be searched. The contract adds a firm warning: "Never read as a first occurrence". Being unable to search the past is recorded as its own value, separate from `first_occurrence`, and the specialist's write-up should keep the two apart.